Priya works in recruiting and spends her day split between her web browser and her company's Microsoft tools. She has started learning Claude Cowork and wonders whether Claude can also be used in those places.

The part of the Claude Academy course "Introduction to Claude Cowork" that answers her is called "Use Claude wherever you work". It contains two lessons, each named after the product it covers: "Claude in Chrome" and "Claude for Microsoft 365". For the browser half of her day, Priya takes the Claude in Chrome lesson. For the Microsoft half, she takes the Claude for Microsoft 365 lesson. In the course outline at academy.claude.com, this part sits after "Make Claude Cowork yours" and before "Sharing and safety in Claude Cowork".